**I need task budgets and automatic summaries. What has to give?**

Our long-running agent uses task budgets, threshold compaction, and message threads on the Claude API. I believed the three beta features stacked freely.

*Answer:* The thread has to go. Don't send the `task-budgets-2026-03-13` beta header on a thread that uses the `compact_20260112` edit. With that header, the `compaction` block might contain a value in `encrypted_content`, and the API serves a create request with such a block but doesn't store it. The response looks fine, yet there is no stored thread to continue. If task budgets are required, send the conversation without `thread`. If the thread matters more, keep it and leave the task budgets header off.